**Aren't MCP notifications just a tools thing? Every example I've seen uses `notifications/tools/list_changed`.**

No. Tool list changes are a worked example, but the notification pattern in the Model Context Protocol (MCP) extends beyond tools to other MCP primitives. That wider reach is what enables comprehensive real-time synchronization between MCP clients and servers. In protocol version 2026-07-28, the client sends a `subscriptions/listen` request whose `notifications` filter names the event types it wants. The server answers with `notifications/subscriptions/acknowledged`, listing the subset of that filter it agreed to honor and omitting unsupported types, so read the acknowledgment to learn what you will actually receive. Notifications are best effort, which means clients should also poll to keep results fresh.